**Q: A friend got great results from Claude at `medium` effort. Can I copy that setting and ship?**

Test it first. The effect of Claude's effort parameter (`output_config.effort` in the Messages API, which controls how many tokens go into a response) varies with the type of task. A level that served your friend's workload may behave differently on yours, so evaluate performance on your specific use cases before deploying.

The model matters as well. Claude Sonnet 5.5, for instance, calibrates its levels differently from Claude Sonnet 5, so the same level doesn't yield the same amount of thinking. Moving between those two calls for a fresh effort sweep on your evals.